The error code `url_not_in_prior_context` tells you why `web_fetch`, the tool that retrieves web pages, turned down a URL on a self-hosted Claude Managed Agents server. The tool fetches a URL only when it comes from certain sources. To get the URL accepted, have your client include it in a user message to the session. If you want the agent to read a particular changelog page, for example, write that page's address into the message that asks for the work.